Writing a component's configuration directly inside a Claude Code plugin manifest, instead of in a separate file, works for only some keys. A path relative to the plugin root is the form that every component key in `plugin.json` takes. An object map is an extra option for `commands`, and MCP bundle paths and URLs are extra options for `mcpServers`. Inline configuration is accepted by four keys: `hooks`, `mcpServers`, `lspServers`, and `experimental.monitors`.

```json
{
  "commands": {
    "about": { "content": "Explain what this plugin provides." }
  },
  "mcpServers": "./mcp/servers.json"
}
```